# Before you send `"type": "create"`: commitments that last a whole message thread

Message threads (beta on the Claude Messages API, header `message-threads-2026-08-12` on every request) hold a conversation on the server for a short time. The first call carries `"thread": {"type": "create"}` with full `messages`, `system` and `tools`. Later continue calls carry only the new messages. Several choices made on that first call bind every call after it.

**1. Will this conversation use server-side fallback models?** On the Claude API, the presence of the `fallbacks` field is settled once: every request of the thread has it, or no request does. Its value is free to differ between requests. Introducing the field at turn five, or omitting it at turn nine, produces a 400 `thread_fingerprint_mismatch`.

**2. Should each turn be cached?** A thread caches nothing on its own. For turn-by-turn prompt caching, put a top-level `cache_control` on all requests. It is a fixed field, so it stays the same across the thread. The API attaches it to the last cacheable block of whatever `messages` that request holds. Expect no caching in a short conversation: it begins when the full conversation, `system` and `tools` together reach the minimum cacheable length.

**3. How many breakpoints go on `system` and `tools`?** A request with `thread` may carry 4 `cache_control` breakpoints at most. Those on the create request's `system` and `tools` are charged again to each continue request, although continue requests leave both fields out.

**4. Is each breakpoint where it should stay?** Once sent, a breakpoint can't be shifted or withdrawn in that thread. If you marked message blocks yourself and later replay the full conversation in a new create request, clear the marks from earlier messages and keep one on the last block.